**`get_response_text(response)`**

`get_response_text` is a Python helper from the Claude Cookbook notebook "Best practices for using vision with Claude," which calls `claude-opus-5-5` through the Anthropic Python SDK. It takes the object returned by `client.messages.create`, keeps only the blocks in `response.content` whose `type` is `"text"`, and joins their text. Selecting by type matters because the response may lead with a thinking block, so the text is not always in the first position.

```python
def get_response_text(response):
    return "".join(block.text for block in response.content if block.type == "text")
```